Which number goes on the internal bill? A developer at a landscape design company is generating monthly statements so that each studio pays for its claude.ai projects, and the cost rows show two large figures with six decimal places.

In a Usage and Cost Analytics API cost report by project and project tag (beta, header `analytics-usage-cost-2026-08-24`, Claude Enterprise only), `amount` is the field for charging departments. It is the cost after discounts and before any credits. It might not match the company's invoice, which is worth noting on the statements.

The figure needs converting before it is printed. Both `amount` and `list_amount` are decimal strings in cents, so `"86400.000000"` stands for $864.00 USD. The statement code parses the string and divides by 100. On a seat-based Enterprise plan, `amount` leaves out usage that seats cover.